**Q: My agent works on codebases, not contracts. How should I word the instruction that tells it when a workflow run is appropriate?**

Name both sides in your domain's terms: the tasks that call for a run, and the small tasks that the agent should do itself. In Claude Managed Agents (beta), with dynamic workflows enabled, the agent decides whether to start a run, and the system prompt guides that choice. Scanning a whole repository and checking many sources are typical run tasks. For a code agent:

```text
When you're asked to scan a whole repository, start a workflow run that reads the files in parallel and combines the findings. Look at one or two files yourself, without a run.
```

Never write "always use a workflow run". Every agent in a run uses tokens, so runs belong only on tasks that need them.